A client developer planning next quarter's work hears that a community group agreed on a new way to group tools. He asks whether he can treat it as part of the Model Context Protocol (MCP) specification and start building.

Agreement inside the MCP Progressive Disclosure Working Group is only the first step. The group cannot approve protocol changes itself; its recommendations flow through the SEP process. For an additive spec change, the path is WG consensus followed by Core Maintainer approval. For a breaking or fundamental change, the bar is higher: WG consensus, then Core Maintainer approval plus a wider review. Before committing, the developer should find out which kind of change it is and whether Core Maintainer approval, and the wider review where it applies, has actually happened.